**Naming today's work so it can be found next month**

Just before a holiday, Farid finishes a long agent conversation about restructuring the login code. He usually writes the conversation's ID on a sticky note so he can return to it.

With the Python Agent SDK he can give the session a recognizable name instead. `list_sessions()` returns past sessions newest first, so `limit=1` together with the project's `directory` gives the one he just finished. If the list is non-empty, he passes that session's ID and a new title to `rename_session()`. Both functions are synchronous.

```python
from claude_agent_sdk import list_sessions, rename_session

sessions = list_sessions(directory="/path/to/project", limit=1)
if sessions:
    rename_session(sessions[0].session_id, "Refactor auth module")
```

The new title appears in `SDKSessionInfo.custom_title` on subsequent reads. `SDKSessionInfo` is the metadata object that `list_sessions()` returns, so Farid can spot "Refactor auth module" when he lists the project's sessions after his break.